**Our Git host takes tokens only with the account's real login name. Can I tell self-hosted Claude Managed Agents which username goes with the token?**

The requirement runs the other way: your Git host has to fit what self-hosted Claude Managed Agents expects. The host must accept the token as the password of HTTP Basic authentication, under the username `x-access-token`. A host that insists on the account's own login name alongside the token doesn't meet that condition.

Ask whoever runs the host whether it accepts that exact pair, with `x-access-token` as the user and the token as the password. Switching to SSH keys isn't a workaround, because the server doesn't support SSH.